**`shared.anchor_task` in a social studies `differentiation.json` holds the essential question, right?**

Yes. The `k12-lesson-differentiation` skill, published in the anthropics/k12-teacher-skills repository, adapts an existing lesson into tiered versions and writes its content into `differentiation.json`. Its social studies mapping puts the lesson's essential question, also called the compelling question, in `shared.anchor_task`. Take care not to confuse that key with `anchor_activity`, a similarly named shared item. The skill uses `anchor_activity` for the "If you finish early" task printed on all three tiers' worksheets.